`aws-external-anthropic.{region}.api.aws` is the base URL of Claude Platform on AWS, and it serves the Claude API format, with paths shaped as `/v1/{endpoint}`. The two Amazon Bedrock integrations differ. `bedrock-mantle` exposes the Messages API at `/anthropic/v1/messages` on `bedrock-mantle.{region}.api.aws`. `bedrock-runtime` offers the Converse and InvokeModel APIs on `bedrock-runtime.{region}.amazonaws.com`.